Three people at a startup each want an interactive tool. Oskar is choosing spacing and fonts for a settings page, Mei is assembling a SQL query, and Dev, a new hire, wants to find the gaps in what he knows about the product's domain.

The playground skill in Anthropic's claude-plugins-official repository has a template for each of them. It builds playgrounds, single HTML files with controls, a live preview and a copyable prompt, and it tells Claude to load the template that matches the request. Oskar's request matches `templates/design-playground.md`, which is for visual design decisions: components, layouts, spacing, color and typography. Mei's matches `templates/data-explorer.md`, which is for data and query building: SQL, APIs, pipelines and regex. Dev's matches `templates/concept-map.md`, which is for learning and exploration: concept maps, knowledge gaps and scope mapping.